**Reporting failed tool calls**

A QA engineer wants an alert whenever her test agent's tool call fails, but not when it was merely interrupted. Her first attempt searched `tool_response` for the word "error". The TypeScript Agent SDK has a separate hook event for this, `PostToolUseFailure`. A hook is a callback tied to an agent event, and this one receives a `PostToolUseFailureHookInput`:

```typescript
type PostToolUseFailureHookInput = BaseHookInput & {
  hook_event_name: "PostToolUseFailure";
  tool_name: string;
  tool_input: unknown;
  tool_use_id: string;
  error: string;
  is_interrupt?: boolean;
  duration_ms?: number;
  mcp_server?: McpServerProvenance;
};
```

Unlike `PostToolUseHookInput`, this type has no `tool_response`. She puts the `error` string in the alert and skips the alert when `is_interrupt` is `true`. `is_interrupt`, `duration_ms` and `mcp_server` are optional. `mcp_server` is present when the tool comes from an MCP server and requires Agent SDK v0.3.274 or later.